**Linear connector for Claude Tag**

The Linear connector is a Claude Tag integration that an admin adds under Organization settings > Claude Tag > Claude's connectors. It gives Claude two abilities in Linear: filing tickets and posting status updates. Claude does this work from a thread, so a discussion can lead to a Linear ticket without leaving the conversation. The abilities apply in any channel where the Linear connector is on.